**Flashcards: ZDR and HIPAA readiness by Claude platform and product**

Two terms appear on these cards. ZDR (zero data retention) means prompts and responses are not stored at rest after the API response returns, save for legal compliance or combating misuse. HIPAA readiness means data can be retained with safeguards for protected health information.

**Front:** Which two cloud platforms offer Anthropic's ZDR on request, one on AWS and one on Google Cloud?
**Back:** Claude Platform on AWS and Claude Models on Google Cloud (Anthropic managed).

**Front:** A customer on Claude Platform on AWS wants ZDR turned on. Whom do they contact?
**Back:** Their Anthropic account representative.

**Front:** Is HIPAA readiness offered on Claude Models on Google Cloud (Anthropic managed)?
**Back:** Yes. That platform has its own documented requirements for it.

**Front:** Who is the data processor on Amazon Bedrock, and what follows from that?
**Back:** The cloud provider is, not Anthropic. Controls equivalent to ZDR or HIPAA readiness must be looked up in Bedrock's data retention and compliance policies.

**Front:** Which Google Cloud variant falls outside Anthropic's Claude API retention policy?
**Back:** Claude Models on Google Cloud (Google managed). The cloud provider processes the data there, so that platform's policies set out the equivalent controls.

**Front:** Does Claude for Excel work under ZDR?
**Back:** No. It is not currently eligible for ZDR.